Managed Agents credentials live inside a vault, so every credential path in the Anthropic Rust SDK starts with `/v1/vaults/{vault_id}/credentials`. A POST there is `create(CredentialCreateParams)`, and a GET is `list(CredentialListParams)`, which yields `Page<BetaManagedAgentsCredential>`. Adding `/{credential_id}` addresses one credential, with GET for `retrieve`, POST for `update` and DELETE for `delete`. A further `/archive` segment with POST is `archive`. Deletion yields `BetaManagedAgentsDeletedCredential`, while creating, retrieving, updating and archiving yield `BetaManagedAgentsCredential`. The call chain mirrors the nesting: the beta accessor is `client.beta().vaults().credentials()`.

```rust
// params: CredentialDeleteParams
client.beta().vaults().credentials().delete(params).await
// BetaManagedAgentsDeletedCredential
```